**Q: Do I have to pick just one of CLAUDE.md, output styles or `append` in the Claude Agent SDK? I assumed they were mutually exclusive.**

You can combine them, since the approaches compose. Let a persistent output style or a CLAUDE.md file set the long-lived behavior. Then use `append` on the `claude_code` preset, the system prompt that the Claude Code CLI uses, to layer instructions for a single session on top. The saved style or file isn't modified.

In Python, the session layer looks like this:

```python
system_prompt={"type": "preset", "preset": "claude_code", "append": "..."}
```

In TypeScript, it's `systemPrompt: { type: "preset", preset: "claude_code", append: "..." }`. The appended text lasts for that session only, while the files persist.